To have Claude analyze data, build a spreadsheet or produce a report with charts, use the Excel Skill, `xlsx`. For creating a presentation, editing slides or analyzing a deck's content, the match is PowerPoint, `pptx`. Creating a document, editing its content or formatting its text calls for Word, `docx`, and formatted PDF documents and reports call for `pdf`. These four are Anthropic's pre-built Agent Skills, ready for immediate use. On the Claude API they require the code execution tool, whose container runs them. Claude Code does not include them.